After a toy distributor switched identity providers, its administrator registered a different return address for command-line sign-in to the self-hosted Claude Managed Agents server. The wiki still shows the bare login command, and a developer is asked to update it.

The bare `cma-server-admin login` command goes with the redirect URI `http://127.0.0.1/callback`. With one of the other redirect URIs, developers add the matching `-listen` flag:

| Provider | Registered redirect URI | Flag to add |
| --- | --- | --- |
| Microsoft Entra ID | `http://localhost/callback` | `-listen localhost:0` |
| One that requires the port in the URI | A fixed port, such as `http://127.0.0.1:8123/callback` | `-listen 127.0.0.1:8123` |

So the developer asks the administrator which URI was registered and writes the flag from that row into the wiki. The port 8123 is an example; the flag and the registered URI carry the same port.